Key points, action items and decisions from a Zoom meeting can be captured in an AI-generated summary through the feature called Smart Summary. A Windows app on the Zoom Meeting SDK learns about the feature's events by writing a class derived from `IMeetingAICompanionSmartSummaryHelperEvent` and passing the address of an instance to `SetEvent`, as the Zoom plugin's example in Anthropic's knowledge-work-plugins repository does:

```cpp
summaryHelper->SetEvent(&summaryHandler);
```

Here `summaryHandler` is the instance of the derived class, and `summaryHelper` is the pointer that gives access to Smart Summary, of type `IMeetingAICompanionSmartSummaryHelper*`.